A tech lead is estimating a project in which Claude will answer questions about a logistics company's thick operations manual. The plan is to send Claude only the relevant parts of the manual, and a teammate has guessed it is a one-line change to the prompt.

The estimate needs more room. Sending only the relevant parts is Retrieval Augmented Generation (RAG), and it introduces complexity that the developer has to manage. Two pieces must exist before the prompt can be built. The first is a preprocessing step that splits the manual into chunks, which are smaller pieces of the text, and it involves choosing among several chunking strategies. The second is a search mechanism that finds the chunks relevant to each question. Both belong in the schedule alongside the call to Claude.